**Connecting a Bedrock agent to an MCP server**

A Claude Managed Agents agent on Amazon Bedrock reaches an MCP server by way of an Amazon Bedrock AgentCore gateway. Two servers of the same agent cannot share a gateway. You supply the gateway's ARN as `gateway_arn` and choose a `name` (1 to 255 characters) for `mcp_toolset` configurations to refer to. In the beta `POST /anthropic/v1/agents` body, the entry sits in `mcp_servers` with `type` set to `"aws_agentcore_gateway"`:

```json
{
  "mcp_servers": [
    {
      "type": "aws_agentcore_gateway",
      "gateway_arn": "<gateway ARN>",
      "name": "inventory"
    }
  ]
}
```